The build is red on a homebrewing log written in Rust. Its developer wants Claude to turn brew-day notes into a struct, copied a derive line onto `Batch`, and now the compiler can't find the traits named there. The project's only dependency so far is the SDK itself.

Typed structured outputs in the Claude Rust SDK, where the response is deserialized into a type that the developer defines, rely on two other crates. `JsonSchema` comes from `schemars`, and `Deserialize` comes from `serde`. One command adds all three crates with their features:

```bash
cargo add anthropic schemars serde --features anthropic/schemars,serde/derive
```

The features are `schemars` on the `anthropic` crate and `derive` on `serde`. Each trait is then imported from its own crate:

```rust
use schemars::JsonSchema;
use serde::Deserialize;

#[derive(Debug, Deserialize, JsonSchema)]
struct Batch {
    style: String,
    dry_hopped: bool,
}
```

`Batch` can now be named in `client.messages().parse::<Batch>(params)`.